A team on Claude Platform on AWS might add a Deny to stop a role from downloading batch results, then discover that the role can't read the batch's metadata either. The outcome is expected. The batch results route and the batch metadata route are authorized by the same IAM action, so denying it blocks the pair of reads together. That shared action is `aws-external-anthropic:GetBatchInference`.